Tow truck dispatchers glance at an assistant between calls, so its answers have to be brief. Claude Opus 4.8 powers it, and broad questions such as how to prioritize a storm backlog bring long replies. The developer has been chopping the text after a few hundred characters, which cuts sentences in half.

The length has a cause: Claude Opus 4.8 sizes its response to its estimate of the task's complexity, and open-ended questions usually get much longer answers. A product that depends on a certain style or verbosity might need prompt tuning. To decrease verbosity, the developer can add this instruction:

```text
Provide concise, focused responses. Skip non-essential context, and keep examples minimal.
```

Should a specific habit such as over-explaining remain, additional instructions aimed at that habit can prevent it.